**Applying or posting review findings in Claude Code**

Once Claude Code has found correctness bugs in a change, you may want Claude to apply the findings or publish them where the change is under discussion. Both are options of the `/code-review` skill. To have Claude apply what it found, add `--fix`. To post the findings on a GitHub PR or a GitLab merge request, add `--comment`. Further accepted flags are `--max-findings n|all|default`, `--include-pre-existing`, and `--include-nits`.

```
/code-review --include-nits --max-findings all
```